**Q: I keep hearing that early users of Claude Mythos turned up a huge number of bugs. Is there an actual figure, and what exactly does it count?**

The figure is at least 129,000 verified software vulnerabilities, uncovered between April and July 2026. It was reported by a subset of the organizations in Anthropic's earlier limited-access program for Claude Mythos models, and Anthropic cited it on November 30, 2026 when it announced Claude Mythos 5.2 in AWS GovCloud (US). Three qualifiers belong with the number: it is a minimum, it comes from the organizations' own reports, and it covers only part of the program's participants.